**Flat hashes or nested ones for `batches.create`?**

*I've got an array of hashes like `{ custom_id:, model:, messages: }` to send as a Claude API Message Batch from Ruby. Is that shape OK, and what does the call hand back?*

Nest it one level. In the Claude Ruby SDK, each hash in the `requests:` array has two keys: `custom_id`, your label for the request, and `params`, which holds `model`, `max_tokens` and `messages`.

```ruby
batch = client.messages.batches.create(
  requests: [{
    custom_id: "request-1",
    params: {
      model: :"claude-opus-5-6",
      max_tokens: 16000,
      messages: [{ role: "user", content: "Summarize climate change impacts" }]
    }
  }]
)
puts "Created #{batch.id}"
```

The return value is a batch object. Store its `id`, because a batch can take up to 24 hours and the later calls to `retrieve`, `results_streaming` and `cancel` all take that ID.